**Where a long Claude Code task runs**

A refactor across dozens of files can take Claude Code hours, longer than anyone sits at one terminal. For such a task to finish, the work has to continue after you walk away, and you need some way to answer Claude when it asks for a decision. Claude Code offers two ways to do this: Remote Control and a cloud session. Either one lets you check progress and reply from a phone or a browser, so remote access does not separate them. The difference is where the work runs, and that location determines what Claude can reach and what closing your laptop does.

*Remote Control* leaves the session on your own machine from start to finish. The web and mobile interfaces act as a window into that local session. Claude keeps your full local environment: the filesystem, MCP servers, tools, and project configuration. In exchange, the computer has to stay on and the `claude` process has to keep running. Closing the terminal or stopping that process takes the session offline. A laptop that sleeps or closes is a milder case, because Claude Code reconnects automatically once the machine is back online.

*A cloud session* moves the work to a cloud VM, which begins from a fresh clone of your repository. Claude sees whatever you have pushed, the repo's CLAUDE.md included, and nothing that exists only on your machine. The session carries on after you shut the laptop, and any device can check on it or steer it.

Picture a colleague covering your evening. Under Remote Control, they sit at your desk with every drawer available and stop when the office closes. In a cloud session, they work in another office that stays open, holding only the folder you sent.